**Archiving a vault credential on Claude Platform on AWS**

*We run on Claude Platform on AWS. Do I still send the credential archive request to api.anthropic.com?*

No, Claude Platform on AWS has a regional host of its own. The beta Archive a Credential call is a `POST` to this URL:

```
https://aws-external-anthropic.$AWS_REGION.api.aws/v1/vaults/$VAULT_ID/credentials/$CREDENTIAL_ID/archive
```

The path after the host matches the one on the Claude API. Anthropic's AWS example sends three `anthropic-` headers with it:

```bash
-H 'anthropic-version: 2026-10-21' \
-H 'anthropic-beta: managed-agents-2026-04-01' \
-H "anthropic-workspace-id: $ANTHROPIC_AWS_WORKSPACE_ID"
```

The workspace ID goes in the `anthropic-workspace-id` header rather than in the URL. Authentication differs too: the AWS example signs the request with AWS SigV4 instead of sending an API key as a bearer token.